**Memory versions: one per change, altered only by redaction**

A memory version, in the Claude API's beta memory stores, is one entry in a memory's history. Every change to a memory adds exactly one of them. From then on the version stays as it was written, with a single exception: redaction can change it. Redaction is performed through the Redact a Memory Version endpoint, `POST /v1/memory_stores/{memory_store_id}/memory_versions/{memory_version_id}/redact`.